On his first week at an agency, a junior account manager is asked to prepare a report on a client's presence in AI answers. Before pulling any figures, he has basic questions: which sites he is able to see, which periods he can report on, who is an authorized user, and how many credits have been used.

The AthenaHQ plugin for Claude groups these questions under account context. AthenaHQ is a platform for measuring and improving how brands appear across AI answer engines, and the plugin's account context capabilities cover accessible websites, date ranges, authorized user lookups and credit usage. The list of accessible websites matters first, because access is limited to the organization and websites available to the authenticated AthenaHQ account. A client site that is not available to his account is out of reach through the plugin.